**Hi! First time touching OAuth. If a customer is already linked under the old billing scope, do I have to build a special upgrade flow, maybe with a fresh user profile?**

Neither is needed. With Linked billing (a beta feature of Claude Platform OAuth that lets customers pay for Claude usage in your product through their own Claude organization), the move away from the deprecated `org:billing_attribution` scope is done by having the customer approve again. That means the same approval they went through when they first linked, this time asking for `billing:attribution offline_access`.

Use the customer's existing user profile, and don't unlink them first. Beforehand, the app needs `billing:attribution` and **Offline access** turned on under **Permissions** in the Claude Console, plus a default workspace.